# Reasoning compared with computation in the math-olympiad skill

Anthropic's math-olympiad skill, in the anthropics/claude-plugins-official repository, takes the position that "Competition math is reasoning." Its rules differ by mode and by kind of tool.

| Case | Status |
| --- | --- |
| Solvers and verifiers in the tight-budget workflow | Thinking only |
| Deep mode | Computation allowed, within bounds |
| Bash, Python, WebSearch, Read, Write, or any tool that runs code or fetches data | Banned by the solver prompt |
| StructuredOutput or a similar return-mechanism call | Allowed, since it reports work and does not do it |

An example shows the deep-mode bound: a recurrence that is doubly-exponential can't be computed beyond about n~30, and the skill says to work mod 2^m instead.

Wording alone enforces the ban. The skill explains that the Agent tool, which launches subagents, cannot restrict their tools, so it requires a verbatim prompt starting "NO COMPUTATION". It warns that a session omitting the first two paragraphs gets subagents that grind Python for 30 iterations and confidently reach wrong answers. A pattern that fits n≤10 but fails at n=100 is not a proof.

In place of code, each solver receives a starting angle, varied across agents and detailed in `references/solver_heuristics.md`. The eight angles are small cases tested past n=3, an invariant or monovariant, the extremal case, induction, symmetries, working backwards, dropping a condition to see where the claim turns trivially false, and generalizing.

What comes back is an argument. A solver returns its final state under six fields: Verdict (complete solution, partial result or no progress), Rounds, Method, Detailed Solution, Answer and Self-verification notes. Its prompt counts a right answer from flawed reasoning as a failure and forbids hiding gaps.